**Q: My understanding is that an agent built on the Claude Agent SDK just answers questions about code, and I'd still have to apply every change and run everything myself. Right?**

No, these agents can do considerably more than answer questions. The Claude Agent SDK is designed for creating autonomous agents, and it gives them Claude Code's capabilities. An agent you build with it can:

- understand a codebase,
- edit files,
- run commands, and
- execute complex workflows.

Editing files and running commands are actions the agent itself can take, so you aren't limited to receiving advice and applying it by hand. To try it in TypeScript, install the `@anthropic-ai/claude-agent-sdk` package from npm.